**What goes in `content` when I return tool output to Claude?**

My Python tool function doesn't always return text. What should I put in that field?

The `content` field of a tool result block (the block you send to the Claude API after running a tool that Claude requested) holds the output of your tool function, converted to a string. A current-time tool, for example, could return "12:47:13":

```python
{
    "type": "tool_result",
    "tool_use_id": response.content[1].id,
    "content": "12:47:13",
    "is_error": False
}
```

When your function produces something other than a string, such as the number 20 from a calculator tool adding 10 + 10, convert it to a string before placing it in `content`. In the code, `response.content[1]` is Claude's tool use block.